**Getting Claude's code to parse tool output as JSON**

In programmatic tool calling on the Claude API, a tool result reaches Claude's Python script as a string. To work with rows as data, the script in the code execution container has to parse it:

```python
rows = json.loads(await query_database({"sql": "<sql>"}))
```

A supported model such as `claude-opus-5-6` attempts this kind of deserialization when it is told that the tool returns JSON, and fuller information about the output schema improves how it processes the result. That information belongs in the tool definition's `description`, for example "Returns a list of rows as JSON objects."